**Briefing: the "What If the Odds-Maker Built This" plugin**

"What If the Odds-Maker Built This" is a plugin in the Claude marketplace on claude.com. The listing names its maker as Lex from SigmaStudioz and shows its developer tier as Verified. In the marketplace, Verified is the label for plugins that come from developers whose identity Anthropic has verified, so the label says something about who the developer is.

The listing states the plugin's aim in one phrase: "Run the numbers before the opinion." It then names four things that those numbers cover. The first is expected value. The second is break-even. The third is how much the sample can tell. The fourth is the one variable that flips the decision. These descriptions are the listing's own account of what the plugin is for.

Under "What's included", the listing shows a single item, a skill named `what-if-the-odds-maker-built-this`. Its description says to load it for decisions that rest on a comparison of two sampled groups. It counts raw figures among such comparisons and gives three examples of them: purchases per visit, signups per visitor and failures per attempt.

In short, the listing presents a one-skill plugin from a Verified developer, Lex from SigmaStudioz, aimed at decisions where two sampled groups are being compared and the numbers are meant to come ahead of an opinion.